Event producer Malik forwards four error numbers to his contractor. In their custom Windows meeting app, a promotion for a panelist was refused, a feature wouldn't start in one meeting, a setting failed on one laptop, and a sign-in was rejected.

Each corresponds to a global error code of the Zoom Windows Meeting SDK, as listed in the partner-built Zoom plugin's troubleshooting guide in `anthropics/knowledge-work-plugins`. `SDKERR_FAIL_ASSIGN_USER_PRIVILEGE` (19) means the user cannot be assigned the new privilege. `SDKERR_MEETING_DONT_SUPPORT_FEATURE` (20) means the current meeting does not support the requested feature. `SDKERR_SETTING_OS_DONT_SUPPORT` (25) means the current operating system doesn't support the setting. `SDKERR_EMAIL_LOGIN_IS_DISABLED` (26) means email login is disabled. The guide is written for SDK v6.7.2.26830 and warns that error codes differ between versions, so the contractor also checks the installed version.